A shell-level `ANTHROPIC_API_KEY` wins over the `ANTHROPIC_API_KEY` line in `.env` when Docker Compose starts the development stack of self-hosted Claude Managed Agents. This matters when the readiness check answers `not_ready` with `upstream` in the state `failed`, meaning the Claude API rejected the key. Correct the key in `.env`, and if the shell sets the variable too, remove it before restarting:

```bash
unset ANTHROPIC_API_KEY
docker compose up -d
```

Run these in the terminal kept for `docker compose` commands.